**To scaffold a skill inside my Claude Code plugin I run `init_skill.py`, correct?**

That script belongs to the generic skill-creator, and plugin skills are set up differently. According to the skill-development skill in the plugin-dev plugin, they are created directly in the plugin's `skills/` directory with a simpler manual structure. Step 3 of its Skill Creation Process uses two commands:

```bash
mkdir -p plugin-name/skills/skill-name/{references,examples,scripts}
touch plugin-name/skills/skill-name/SKILL.md
```

The first command makes the skill's directory along with `references`, `examples` and `scripts` subdirectories. The second creates an empty SKILL.md, the file every skill requires, which is filled in during the editing step that follows.